**Our internal templates would go inside a Claude skill. Is skill content used for training, and who can see it?**

A skill is a package of instructions and reference files that teaches Claude how your organization does a task. On Claude Team and Enterprise plans, anything you put in one is treated like anything else you give Claude. It is not used for training by default. It is visible only where the skill is shared, and to admins through routes such as the organization-wide data export that the Primary Owner can run. Sharing therefore determines which colleagues see your templates, and Owners decide who can create, share and publish skills in the organization.